**No HCPCS Level II codes from memory**

HCPCS Level II codes, which in the scope of the Claude for Healthcare `procedure-coding` skill include supplies, devices, observation and screening services, are not suggested from memory by that skill, according to its README in Anthropic's anthropics/healthcare repository. Level II coding instead depends on a connector being available. The required component is an MCP (Model Context Protocol) connector named `hcpcs_codes`.